Epic, a customer quoted on Anthropic's Claude Platform page, reported on its early testing of Claude Sonnet 5.5, the model Anthropic lists as its high-performance option for coding and agents. According to Epic, the model "cleared the same quality bar you'd expect from a higher-tier model." The company named two checks on which it held up: a system design audit and a data-flow review. This judgment comes from Epic's own early trials.